**What stays fixed and what varies across the math tiers**

Anthropic's `k12-lesson-differentiation` skill turns one math lesson into three worksheets, for Below (Group A), At (Group B) and Above (Group C). Its math reference separates the parts that every student sees from the parts that belong to a single tier.

| Element | Below | At | Above |
|---|---|---|---|
| Vocabulary glossary | Same | Same | Same |
| Sentence frames | Same | Same | Same |
| Scaffold block above a problem | At most one per problem | None | None |
| "If you finish early" task | Same | Same | Same |
| Reflect question | Same | Same | Same |

**The fixed parts.** The glossary, sentence frames, anchor task and open-ended reflective prompt are required on all three sheets under rubric O5, which concerns UDL (Universal Design for Learning) across all tiers. They are drawn from the common `shared` data, which makes them identical by construction. The early-finisher task arrives through `from_shared: anchor_activity` and the closing question through `from_shared: reflect_prompt`. The outline prints two sentence supports for students:

- "I know ____ and ____. The part I don't know is ____."
- "My strategy was ______ because ______."

**The varying parts.** Only the Below worksheet carries problem scaffolds. Each is headed "For Problem N — ...", is placed directly above the problem it serves, and follows the R4/R7 fade, named for two of the skill's eight differentiation rules. Add-ons that belong to one tier are given headed sections of their own; the Above tier's "Go further" extension is the example the skill names.